**After merging my imported project, none of its memory notes show up. Are they gone for good?**

They're still on your computer. A project merge in Claude Desktop on third-party (3P) normally copies the duplicate's memory notes into the existing project, but it skips that copy in two cases: on Claude Desktop versions before 6.6395.0, and when the disk is nearly full. Notes that the merge doesn't copy stay on the computer, though the app no longer shows them. Ask your administrator to restore them. If you have more duplicates to merge, check your app version and free disk space first.